Colored badges are planned for an internal portal at a courier cooperative: each change to a security sign-off in its Claude organization gets an "old" badge and a "new" badge. The front-end developer needs to know which values to expect and when a badge stays blank.

The data is in `org_security_control_attestation_updated` activities from the Compliance API's Activity Feed, which record changes to attestations on the Security posture page. `status` is the attestation's value and `previous_status` is its value before the change. Both draw on the same three values:

| Value | Meaning |
| --- | --- |
| `completed` | Completed |
| `accepted_risk` | Accepted risk |
| `control_failed` | attested as Failed |

The "new" badge is blank when the attestation was cleared, since `status` is then absent. The "old" badge is blank when `action` is `attested`, since `previous_status` is then absent. A missing key and a `null` value should render the same way.